**Finding tool calls when the session never goes idle**

A client that waits for a session to pause before looking for tool calls can wait indefinitely once async tools are on in Claude Managed Agents (beta). Async tools let the agent carry on during its calls, and ongoing work holds the session in the `running` state. Relying on a webhook has the same weakness, since one may never come for that call. The fix is to hold an event stream open and respond as each call's event, such as `agent.custom_tool_use`, appears, without waiting for `session.status_idle`.